**Q: I'm new to licensing. What do "permissive" and "public domain" licenses actually require, as the `oss-review` skill in Anthropic's ip-legal plugin sees it?**

The skill's permissive bucket lists MIT, BSD-2-Clause, BSD-3-Clause, Apache-2.0, ISC, Zlib and Unlicense. Their key obligations are attribution and preserving the license text. Apache-2.0 adds a patent grant and a NOTICE requirement.

The public domain / dedication bucket lists CC0, Unlicense and WTFPL, so Unlicense appears as an example in both. These dedications typically carry no obligations. The skill adds a caution, however: some of them are contested in jurisdictions that don't recognize dedication to the public domain. The plugin is part of the claude-for-legal repository.